**Q: None of the existing Claude Cowork plugins match how our team works. Are we stuck bending our process to fit one?**

No, you can build your own by working with Claude Cowork. A plugin is a packaged set of skills (playbooks for tasks) built around a job, and Cowork handles the assembly: it bundles the skills your workflow needs, includes any connectors the workflow depends on, and packages the result so that it installs easily into your instance of Cowork. Look through the Directory at Customize → Plugins first, since your admin may have already published plugins for your organization.